# Timeline: two Managed Agents tool calls answered side by side

A Claude Managed Agents session (beta, TypeScript SDK) asks for two custom tools, which are tools the client executes itself. Call A, `lookup_order`, has `evaluated_permission` `"allow"`. Call B, `issue_refund`, has `"ask"`. Anthropic's reference custom tool loop calls `updateTasks` after each event, which works out the needed steps under keys such as `run <call id>` and `confirm <call id>`.

| Event | Reaction |
|---|---|
| `agent.custom_tool_use` for A | The `run` step starts without being awaited. |
| `agent.custom_tool_use` for B | The `confirm` step starts and prompts the user while A is still working. |
| A colleague's `user.tool_confirmation` for B, no `processed_at` | Ignored, because it is only queued and may be dropped. |
| The same confirmation, processed, `allow` | `confirm` is no longer needed, so its task aborts and the prompt ends. `run` starts for B. |
| B's tool throws | An error result goes out. |

```typescript
{
  type: "user.custom_tool_result",
  custom_tool_use_id: call.id,
  content: [{ type: "text", text: `Tool failed: ${error}` }],
  is_error: true
}
```

A tool that returns an empty string is reported as `"(no output)"`. Whatever the aborted prompt throws is ignored, whereas an error from a task that was not aborted is logged and ends the process with `process.exit(1)`.

The colleague's answer counted because the first processed confirmation decides a call regardless of its sender. An earlier run of the same process qualifies too. So does a script holding an API key, a Claude API access token or a self-hosted worker's cloud credentials, which could approve its own call. Such credentials belong out of the script's reach. Where that is impossible, the client records the user's answer before sending it and runs an `ask` call only if that record allows it.